`anthropic-beta: ce-plugins-2026-09-01` is an optional header on List Plugin Marketplaces (`GET /v1/organizations/plugin_marketplaces`), the Plugins API endpoint for Claude Enterprise organizations. The endpoint accepts it but does not require it. Leaving it out has one consequence: the request must then carry the `anthropic-version` header, as this call does.

```bash
curl https://api.anthropic.com/v1/organizations/plugin_marketplaces \
    -H 'anthropic-version: 2026-10-21' \
    -H "Authorization: Bearer $ANTHROPIC_API_KEY"
```